**How agents invoke async tools when you self-host**

Async tools work without a script on a self-hosted Claude Managed Agents server: the agent makes every call itself instead of writing a script. Your inference setup decides whether to use them at all. If model calls go through a model gateway, or to Amazon Bedrock in AWS GovCloud, create your sessions without async tools.